If HIPAA eligibility is a requirement for a workload, using only one part of Claude's managed agent feature does not get around the limit. Calls to `/v1/agents` are ineligible, and so are calls to `/v1/sessions` and `/v1/environments`. The rule covers all sub-features, which makes Claude Managed Agents (beta, on the Claude API and Claude Platform on AWS) a feature that such workloads should not depend on.